**`org_external_key_validated` in the Compliance API**

In the Claude Compliance API activity feed (`GET /v1/compliance/activities`), `org_external_key_validated` records that a CMEK external key config was validated against the customer's KMS. The activity's `validation_result` field reports the outcome of the encrypt/decrypt roundtrip, with three possible values: `"success"`, `"failure"` and `"unspecified"`. The activity type alone therefore does not show that validation passed, because `validation_result` can be `"failure"`.